Minutes after a teammate publishes a new linting plugin to the team's marketplace, Jun wants it in Claude Code. The onboarding wiki tells him to update the marketplace by hand first, since freshly published plugins otherwise would not install.

That wiki step is out of date. Claude Code 2.1.232 (August 13, 2026) made the install command refresh the marketplace, the source the plugin comes from, before installing:

```
/plugin install plugin@marketplace
```

Jun replaces `plugin` with the plugin's name and `marketplace` with the name of his team's marketplace. Newly published plugins install without a manual marketplace update. If `claude --version` shows something older than 2.1.232, the manual step in the wiki still applies to his installation.